While adding delegation to a newsletter-curation bot, a Python developer goes looking for the extra HTTP header that he assumes will unlock it. The feature he wants is the multiagent session in Claude Managed Agents, where a coordinator agent hands work to other agents within one session.

No extra header exists for it. Managed Agents is in beta under the header `managed-agents-2026-04-01`, and the SDK sets that header automatically on all `client.beta.agents.*` and `client.beta.sessions.*` calls. Multiagent sessions require nothing more, so he writes the `multiagent` block and no header code:

```python
agent = client.beta.agents.create(
    name="Newsletter curator",
    model="claude-opus-5-6",
    system="Delegate each topic to a copy of yourself. When a request needs dozens of sources read, start a workflow run.",
    multiagent={"type": "multiagent_20261001",
                "subagents": {"type": "enabled", "predefined_agents": [{"type": "self"}]},
                "workflows": {"type": "enabled"}},
)
```

The `{"type": "self"}` entry lets the agent delegate to copies of itself.